Two filters stand between an incoming event and the handling code when a Python SDK client rejoins a Claude Managed Agents session (beta). One ignores the types `event_start` and `event_delta`, as this connection has no delta previews enabled. The other ignores IDs that were already encountered. Whatever passes both is remembered through `seen_event_ids.add(event.id)`. The set starts from a `client.beta.sessions.events.list` call made after the stream has opened and begun buffering.

```python
with client.beta.sessions.events.stream(session.id) as stream:
    history = client.beta.sessions.events.list(session.id)
    seen_event_ids = {past_event.id for past_event in history}
    for event in stream:
        if event.type in ("event_start", "event_delta"):
            continue
        if event.id in seen_event_ids:
            continue
        seen_event_ids.add(event.id)
        print(event.type)
```